The owner of a bicycle repair shop hears that a check of his Xero books turned up no double entries, and he asks what exactly was looked at. The month-end-prep skill in Anthropic's small-business plugin tells Claude to answer that as part of the result. After a duplicate scan of a Xero ledger, Claude is to say what was scanned, in words such as "bills and invoices, not bank lines", so the owner knows what the clean result covers.

The distinction matters in Xero because a bill entered twice sits as two unpaid documents and produces no bank line until one is paid. A clean scan of bank lines can miss it, so the skill directs the scan at bills and invoices. The mapping for this work is in the skill's `xero-reconcile.md` file.